**Token permissions for reading a GitLab plugin project**

Ingrid administers GitLab for a travel booking company. A colleague wants a token so that claude.ai can pull in the company's plugins, and she is staring at the permissions form, unwilling to tick every box on a guess.

The token goes into the GitLab configuration (public beta) that organization plugin sync uses. To sync the marketplace, the project that lists the plugins, the token needs one of these:

* **Legacy token**: the `read_api` scope
* **Fine-grained token**: **Project: Read**, **Branch: Read**, and **Repository: Read**

Either kind also needs at least the Reporter role, and it must be able to read any plugin source projects on the same host. These permissions cover syncing only. Having Claude create the webhook for automatic sync takes broader permissions and the Maintainer role.